Where do a Skill's files actually reside? A directory like `skills/bigquery/`, with `SKILL.md`, `datasources.md` and `rules.md` inside, sits in the file system of a machine that offers Bash, Python and Node.js. In the Agent Skills architecture on Claude Platform, that machine is the agent virtual machine. A separate part records which Skills are equipped, together with the core system prompt and the equipped MCP servers that link out to remote MCP servers elsewhere on the internet. That part is the agent configuration.